An industry researcher has written up a company's history, management, products and rivals, and asks which pictures that material must support. In Anthropic's financial-services repository, the initiating-coverage skill answers with nine required company and market charts in its Task 4 chart index. Five describe the business itself: company overview/timeline (chart_05), key milestones timeline (06), organizational structure (07), product portfolio overview (08) and customer segmentation (09). Four describe its market: market size evolution, labeled TAM (15), a competitive positioning matrix (16), market share breakdown (17) and competitive benchmarking (18). These charts draw on the company research from Task 1, and the skill says not to start Task 4 until Tasks 1, 2 and 3 are complete.